**I edited the time-limit file and now new Claude Desktop SSH sessions won't start. Related?**

*I changed `/etc/claude-desktop-ssh/settings.json` on our Linux host this morning. I expected a bad file would just be ignored.*

It may well be related, because a bad file isn't ignored. That file sets the no-connection time limit and has three conditions: a valid value (a whole number of minutes, no quotes), correct owner and mode (root-owned, readable but not writable by other accounts, including the folders above it), and a location on the machine's own disk or in the container's image.

If any condition fails, Claude Desktop's remote servers on the host start no new Claude Code engines until root fixes the file. Until then, each remote server keeps applying the limit that it already read, or only the 30 days if it read none.